When Claude Desktop won't start a Code session in a Linux distribution on Windows, check the authentication method and the app version. On Claude Models on Google Cloud (Anthropic managed), gcloud sign-in and credentials files are refused for such sessions, and a helper script is the substitute. In-app Google sign-in works from Claude Desktop 20.10192.0 as long as the **Google OAuth scopes** field has nothing in it; the user's short-lived access token then goes to Claude Code in the distribution. A version older than that can decline to launch them. These are the rules for Code sessions in WSL, Windows Subsystem for Linux.